**Switching a user profile between application and passthrough**

A user profile on the Claude API, the record of an entity that a platform serves, stores an access type. To move a profile to `"application"` or to `"passthrough"`, send the new value to the beta Update User Profile endpoint (`POST /v1/user_profiles/{user_profile_id}`), where it takes the place of the stored one. The body field for this is `access_type`, whose type also permits null. An update that should keep the current access type leaves the field out.

```json
{
  "access_type": "application"
}
```